**Can someone show minimal Python for resuming a web search that paused?**

With the Anthropic Python SDK, check for `pause_turn`, which the Messages API returns when a server-tool loop reaches its iteration limit, and send the assistant content back:

```python
client = anthropic.Anthropic()

response = client.messages.create(
    model="claude-opus-5-6",
    max_tokens=4096,
    tools=[{"type": "web_search_20250305", "name": "web_search"}],
    messages=[{"role": "user", "content": "Search for latest AI news"}],
)

if response.stop_reason == "pause_turn":
    messages = [
        {"role": "user", "content": "Search for latest AI news"},
        {"role": "assistant", "content": response.content},
    ]
    continuation = client.messages.create(
        model="claude-opus-5-6",
        max_tokens=4096,
        messages=messages,
        tools=[{"type": "web_search_20250305", "name": "web_search"}],
    )
```

The second call repeats the first call's tools, passes `response.content` unchanged, and adds no new user message. This example handles one pause and sends no container ID. If your response includes a `container`, send its ID back too.